A product manager at an events agency is scoping an internal tool that would touch the agency's online seminars, its staff chat and its shared drawing boards, all of which run on Zoom. He wants to know whether one app can reach that many Zoom products.

The app type to look at is the Zoom General App. In the partner-built Zoom plugin for Claude, published in Anthropic's knowledge-work-plugins repository, the App Types reference calls the Zoom products that such an app can interact with its surfaces, or product contexts. It lists them as Meetings, Webinars, Rooms, Phone, Team Chat, Contact Center, Whiteboard, Virtual Agent, Events, Mail and Workflows.

His three needs match Webinars, Team Chat and Whiteboard, all on that list. Because the General App is modular and the developer picks what is needed, he can leave the other surfaces out of the plan.